### Messaging an existing cloud session from the terminal

To pass a message to a Claude Code cloud session that already exists, give the CLI both the text and the session's ID:

```bash
claude -p "your message" --cloud <session-id>
```

The `-p` part matters here. If you supply only `--cloud <session-id>`, Claude Code can reject the command with an error about attaching, and the fix is to rerun it in the form above. That error reads `Attaching to an existing cloud session is not enabled for your account.`